**Email headers missing on requests from the Claude apps gateway**

*Odd one. I turned on `forward_user_identity: true` for the upstream that points at our proxy, and I do get `x-claude-gateway-user-id`, but no email anywhere. Our identity provider definitely knows everyone's address. Is this a bug?*

It is expected behavior when the gateway finds no email in the identity provider (IdP) token. In that case the Claude apps gateway sends only `x-claude-gateway-user-id`, which holds the token's `sub` claim, and omits `x-litellm-end-user-id` and `x-claude-gateway-user-email`. Check whether your IdP puts the email in a different claim. If it does, set `oidc.email_claim` in `gateway.yaml` to that claim's name and restart the gateway, which reads the file only at startup. Identity forwarding requires a gateway on Claude Code v2.1.233 or later.